# Troubleshooting: After Archiving an MCP Tunnel

These entries cover situations that follow a call to `POST /v1/tunnels/{tunnel_id}/archive`, the Archive Tunnel endpoint in the Claude Tunnels API. That API is in research preview and requires the `anthropic-beta: mcp-tunnels-2026-06-22` header.

**"My connection dropped and I can't tell whether the archive went through."**
Send the request again. If the tunnel was already archived, the retry makes no change and the tunnel is returned.

**"What should the response look like?"**
The endpoint returns a `BetaTunnel` object describing the MCP tunnel. In the example 200 response, the fields are `id`, `display_name`, `domain`, the timestamps `created_at` and `archived_at`, and `type`, which is `"tunnel"`. Compare `id` with the tunnel you meant to archive.

**"The tunnel token is no longer valid."**
This is expected. Invalidating the tunnel token is one of the effects of archival, and the archival cannot be taken back.

**"Certificates I never touched are now archived."**
Archiving a tunnel also archives, within that same operation, all of its certificates that were still non-archived. One request against the tunnel accounts for every one of them, and this too is permanent.

**"Can calling the endpoint a second time restore the tunnel?"**
No. The endpoint is not a toggle. A repeat call leaves the tunnel, its certificates and its token exactly as the first call left them, and only hands back the tunnel object.